**Contents of a message thread and their encryption**

A message thread is the server-side copy of a conversation that the Claude Messages API keeps for a short time when a request includes `thread` (beta). Three kinds of content sit in it: the conversation itself, the system prompt, and the tools. The `system` and `tools` values come from the request that created the thread. All of this is held in memory and encrypted under a server-managed key. Encryption does not change the feature's status, which is not eligible for zero data retention (ZDR).